The morning-note skill, part of the earnings-reviewer plugin in Anthropic's anthropics/financial-services repository, names six trigger phrases in its description: "morning note", "morning meeting", "what happened overnight", "trade idea", "morning call prep" and "daily note". These are the requests the skill is written to answer, and each leads to the same product, a concise note on overnight developments, trade ideas and key events for coverage stocks.